Aisha organizes an online chess tournament whose players live on several continents. Last time, some players showed up an hour late and others could not work out how to join. For the next round she wants Discord posts that leave no doubt about when it starts or how to get in.

`discord-community-event-promotions` addresses both problems. It is one of 15 instruction-only skills in Discord Messages Skills by Automations.app, an independent plugin listed in the Claude marketplace. The skill drafts Discord event copy with exact time zones and verified access details. Its range covers promotion, reminder, agenda, cancellation and attendance copy, so Aisha can use it for the first invitation, the reminder before play, the schedule, and a cancellation notice if plans fall through. The plugin does not send messages, so she publishes each draft in Discord herself.